**Skills disabled, so how did text in `.claude/skills` still reach the agent?**

We run self-hosted Claude Managed Agents with `git.repository_skills` set to `false`. I took that as a block on the directory.

**Answer:** The setting is narrower than a block. With `false`, your server stops pointing agents to the repository's skills, and that is all it changes. Agents can always read those skills, since the directory is part of the repository cloned into the sandbox.

The consequence is that anyone who can commit to the repository can instruct the agent through `.claude/skills`, whichever value the setting has. The check that matters is commit access: review who can commit before you attach a repository to a session.